Claude Code lacks the pre-built PowerPoint, Excel, Word and PDF Skills, yet it does not arrive empty of Agent Skills, the modular packages of instructions and resources that extend Claude. An open-source Skill ships with the product as part of its bundle. The name of that included Skill is the Claude API skill.